Where does a customer look after test requests are sent, and where does their reply to a Safety Case go? When the customer holds a Google Cloud Storage bucket linked to a Claude Platform workspace with Enterprise Frontier Safeguards, one location answers both questions. Checking for newly arrived objects, which can take time to appear, and answering with a response file each happen in the customer's own folders.